# Which action gets a newer version of a GitHub file in a Cowork project?

In organizations that deploy Claude Desktop with their own model provider and have set up the GitHub connector, a Cowork project can hold copies of a repository's text files. The copies don't update by themselves. The action that brings a newer version depends on where the copy now lives. None of this is available when the organization has turned on the project coordinator, because those projects have no **GitHub** option and no **Sync now**.

**In the project where you added the repository:** choose **Sync now**. If you or Claude edited a copy, the edited file is kept as a file of its own, and the repository's version appears beside it.

**In exported work, or after your organization changed the organization ID it sets for the app:** add the repository again. The copies came along, but as ordinary files that Claude Desktop doesn't ask GitHub about. The fresh versions are placed beside the earlier copies.

**On your organization's server, when the copies stayed on your computer:** look under **GitHub** in projects on the server. Add the repository there if it is offered, and upload the files you need if it isn't.

**On your organization's server, when the copies went there with an import:** if you add the repository on the server, delete the imported copies from the project afterward. **Sync now** doesn't update them, so keeping them leaves outdated files in the project.